After a new workspace is created in a Claude Platform organization, some members have access automatically and others do not have it until someone adds them. The difference comes from each member's organization role. A developer or user needs a manual addition, workspace by workspace. A billing member needs none, since that role brings Workspace Billing automatically. An organization admin also needs none and holds Workspace Admin across all of the organization's workspaces.